**Downloaded the zip of the plugin Claude made me. What should be in it before I submit?**

For a plugin built with **Create with Claude** in claude.ai or the Claude desktop app and exported for Anthropic's directory, look for four things in the zip:

* `.claude-plugin/plugin.json`, the plugin's manifest
* the `skills/` folder
* a `README.md`
* a `LICENSE`

Confirm that each one is present right after you download. Having all four is only the first check: you then unzip the folder and go over the manifest and README, and afterward push the folder to a public GitHub repository for submission.